Say your application handles an order lookup for an agent in Claude Managed Agents (beta), running the lookup in its own code. Before it executes, the application should look at the outcome of that call, because permission policies control whether the call can run and the running is in your hands. A tool executed this way is a custom tool. Unless you set another policy, the API gives it `always_allow`, meaning no check is applied. Amazon Bedrock has some differences in how permission policies work.